**Delegating to Claude Code**

"Delegate, don't dictate" describes a way to prompt Claude Code: treat the request as a handoff to a capable colleague. Give context and direction, then trust Claude to figure out the details. For example:

```text
The checkout flow is broken for users with expired cards.
The relevant code is in src/payments/. Can you investigate and fix it?
```

You don't need to specify which files to read or what commands to run, because Claude works that out.